Strangers submit plugins to a blogging platform's marketplace, and the review team wants Claude to build each one, run its tests and patch small errors. The lead engineer asks who decides what Claude may open or run on the review machine.

The team's application decides. In the Claude API, the text editor tool (which reads and modifies files) and the bash tool (which runs tests and build commands) are both client-executed, so the application controls which files and commands are accessible.

```json
{
  "tools": [
    { "type": "text_editor_20250728", "name": "str_replace_based_edit_tool" },
    { "type": "bash_20250124", "name": "bash" }
  ]
}
```

Submitted plugins are untrusted code. A coding agent working on untrusted code should be paired with two limits: a constrained working directory, here the folder holding the plugin, and a command allowlist naming the commands that the application will run.